**My Zoom Windows Meeting SDK app grabs the audio controller at startup, joins the meeting, then tries to mute, and the pointer turns out to be null. What am I doing wrong?**

You are caching the controller too early. Controllers in this SDK come back as `nullptr` when the client is not in a meeting, so a pointer fetched before `meetingService->Join(joinParam)` might be null. Join first, wait until the `MEETING_STATUS_INMEETING` callback arrives, and only then request the controller. Check it for null before calling a method on it. In `MuteAudio(0, true)`, the user ID `0` means yourself.

```cpp
meetingService->Join(joinParam);
// ... wait for MEETING_STATUS_INMEETING callback ...
IMeetingAudioController* audioCtrl = meetingService->GetMeetingAudioController();
if (audioCtrl) {
    audioCtrl->MuteAudio(0, true);
}
```